Doppel's investigation agent goes deeper than a standard scan to see what a suspicious site is really doing. It then pivots, meaning it follows anything unique to the threat actor, such as a phone number, a phishing kit or a dedicated server, to find related sites and infrastructure. According to Anthropic's case study on Doppel, whatever the agent confirms goes back into the Doppel Threat Graph, so the next investigation begins with more of the actor's infrastructure already mapped.